**Adding logging to an existing Claude Code hook**

To log each run of a hook script in Claude Code, edit the hook's JSON settings so that a logging wrapper comes first in the command and your own script follows it. Anthropic's December 11, 2025 article on configuring hooks shows this on a PreToolUse hook with the matcher "Bash", which limits the hook to the Bash tool:

```json
"command": "log-wrapper.sh your-tool-command.py"
```

Swap your script's name in for the placeholder `your-tool-command.py`. The wrapper in front, which logs details and pipes the input onward, is the article's example script log-wrapper.sh.